`brief-section-drafter` is a skill in the litigation-legal (Litigation Counsel) plugin of Anthropic's claude-for-legal GitHub repository. It drafts one part of a legal brief in house style and in line with the case theory, with every fact cited, every case checked and every argument tied to the theory. Its command is `/brief-section-drafter`, followed by an argument naming the part wanted:

```
/brief-section-drafter statement of facts
/brief-section-drafter argument II
```

Plain requests such as "draft the [section]", "write the statement of facts" or "argument section on [issue]" also call for it.